**Does "everyone in your organization" mean only people with the link?**

*Question:* We're on Claude's Team plan. I assumed that if I share an artifact with everyone in the organization, only the people I send the link to can actually get in. Right?

*Answer:* That assumption is wrong. On Team and Enterprise plans, sharing a Claude artifact with everyone in your organization lets anyone there open it, even people you never sent the link to. Before choosing that option, look through what the artifact contains, and include the saved entries (the information people typed in that the artifact kept) in that check. When only a few people should see the artifact, click Share and add just those people by email.